An admin at a marketing agency set up rules for people who find the agency's Claude organization at sign-up. Then an account director mentions he has been inviting teammates by email himself. The admin wonders whether those invitations follow separate rules that need configuring somewhere else.

They follow the same setting. In a Claude Team or Enterprise organization, the New member approval mode, under User provisioning in Organization settings > Organization and access, governs join requests from organization discovery (the feature that lets people find the organization with a work email) and also invitations sent by existing members.

The two modes are "Approve automatically," where people are added without review and billing begins on joining, and "Require admin approval," where nobody is added until an admin approves. Whichever the agency's admin picks also covers the director's invitations.